A high school civics teacher is preparing tomorrow's discussion about something that happened only days ago. He asks himself whether an AI assistant can be accurate about a matter that recent.

Claude's web search feature, which lets Claude search the internet while answering, is meant for this case. According to Anthropic, web search gives Claude access to the latest events and information. The company's claim has a specific scope: it says this access boosts Claude's accuracy "on tasks that benefit from the most recent data." A lesson built around this week's events is such a task, since the answer depends on what is current. Anthropic made the claim in its March 20, 2025 announcement of the feature.